# Who does what when a cloud account gets linked

Platforms that send Claude user profile IDs (the per-customer identifiers attached to requests) to Amazon Bedrock or Claude Models on Google Cloud (Google managed) link their cloud accounts in Anthropic's Verification Portal. The platform can't reverse a link itself, and a link can change the account's access, so assign these roles in advance.

**The planner** lists each AWS account or Google Cloud project that sends requests with user profile IDs. Each one links only to the Anthropic organization that creates the profiles. The platform's own usage stays in a separate account or project, unlinked. Any AWS account meant to have Enterprise Frontier Safeguards or zero data retention (ZDR) comes off the portal list: its link always starts from AWS, and the Anthropic account team explains how.

**The starter** is an admin or owner of the profile-creating organization. They go to `portal.anthropic.com`, open **Linked accounts**, and begin. An organization on Claude Platform on AWS enters through the Claude Console instead: sign in from AWS with the **Admin** role, open the Grants or Programs page (platform.claude.com/settings/grants), and click **Open Verification Portal**.

**The IAM administrator** is someone able to manage IAM in that AWS account or Google Cloud project. They carry out the instructions the portal supplies.

**The starter, again,** returns to the portal to complete verification. The portal might ask about the purpose of the account or project. Choose **Customer use** if it serves end customers, and choose carefully, because a later change might require Anthropic support.

**Done** means the portal displays **Linked** for that account or project.